# How to record changes with `/ip-legal:portfolio --update`

The portfolio skill in the ip-legal plugin of Anthropic's claude-for-legal GitHub repository keeps a register of intellectual property assets and their deadlines in `portfolio.yaml`. Its Mode 4 changes that register:

```
/ip-legal:portfolio --update
```

The mode has three sub-modes, and the kind of change determines which one applies.

**1. Report a filing by hand.** Tell Claude what was filed, for example: "We filed the §8 for TM-US-001 on March 4, specimen attached." The skill instructs Claude to find the matching deadline, set `status: filed`, enter the `filed_date`, and compute the next deadline in the lifecycle. After a §8 declaration, the skill gives that next deadline as the §9 renewal 10 years out. If your role in the plugin's CLAUDE.md profile is Non-lawyer, a consequential-action gate comes first. It asks whether you have confirmed the filing with the attorney or foreign associate who made it, or with the relevant registry, and the deadline is not set to `filed` without an explicit yes.

**2. Sync from an IP management system.** This path applies when Anaqua, CPA Global or a similar system is connected. Claude is to pull the latest docket, reconcile it with the register and flag mismatches. The system of record wins any conflict, so the register is updated to match it. Anything that the register held and the system lacks is surfaced to you.

**3. Change an asset's status.** An instruction such as "Mark TM-US-004 as abandoned" calls for three edits: `status` is updated, `next_deadlines` is cleared, and the date abandoned is noted.